"Unknown or expired state" is an error that can appear while installing the Claude Managed Agents bridge into a Linear workspace, and the remedy is to begin the flow again from `/oauth/authorize`. The quickstart's server accepts a callback only for a flow that it began itself. It enforces this with a value that works once, lasts 10 minutes and is lost on a server restart if still pending: the OAuth `state` value.